`stream.text` is one of the streaming helpers in the Anthropic Ruby SDK. It is available on the stream that `anthropic.messages.stream(...)` returns, and its `each` method iterates over the text streamed from the Claude API. Streaming through that method exposes other helpers too, including accumulation and SDK-specific events.

```ruby
anthropic = Anthropic::Client.new
stream = anthropic.messages.stream(
  max_tokens: 1024,
  messages: [{role: :user, content: "Say hello there!"}],
  model: Anthropic::Model::CLAUDE_OPUS_5_6
)

stream.text.each do |text|
  print(text)
end
```